A museum's exhibit team has a Claude agent drafting wall labels in Claude Managed Agents. Their Java developer can see the finished drafts listed for the session and now wants copies on the museum's server.

The Anthropic Java SDK fetches a session file by ID with `client.files().download(entry.id())`. This call is on `client.files()`, while the session-scoped listing that supplies the entries is on `client.beta().files()` with a beta value. The download is opened in try-with-resources and its body is copied to disk:

```java
var outDir = Files.createDirectories(Path.of("session_files", session.id()));
var page = client.beta().files().list(FileListParams.builder()
    .scopeId(session.id())
    .addBeta("managed-agents-2026-04-01")
    .build());
for (var entry : page.autoPager()) {
    if (!entry.downloadable().orElse(false)) continue;
    try (var download = client.files().download(entry.id())) {
        Files.copy(download.body(), outDir.resolve(entry.id()), StandardCopyOption.REPLACE_EXISTING);
    }
}
```

`REPLACE_EXISTING` overwrites an earlier local copy of the same file.